A technical writer at a software firm is asked to review the text attached to a container of agent memories on Amazon Bedrock. The current text reads "created by ops, ticket closed". She asks who actually reads this field and how long it may be.

The field is the optional `description` argument of `anthropic_beta_bedrock_memory_store`, the Anthropic Terraform provider's resource for a Bedrock memory store. It is free text describing what the store contains, up to 1,024 characters. The agent reads it: the description is shown to the agent in sessions that attach the store, so it should be worded to be useful to the agent. An operations note says nothing about the contents, so she replaces it:

```terraform
resource "anthropic_beta_bedrock_memory_store" "prefs" {
  name        = "User Preferences"
  description = "Per-user preferences and project context."
}
```